"React Native Video Sessions" is a use case in the Zoom plugin, a partner-built Claude plugin kept in Anthropic's knowledge-work-plugins repository on GitHub. It belongs to the plugin's general skill, and its file sits at `partner-built/zoom-plugin/skills/general/use-cases/react-native-video-sessions.md`. The use case describes a flow for building custom mobile video session products in React Native. Its content covers when the flow applies, which skills to chain, and the typical sequence of steps for an app.